**Our app picks the replacement model from its own business rules. Does Claude's `fallbacks` field cover that, or should I look elsewhere?**

Look elsewhere. The `fallbacks` field belongs to server-side fallback, a Messages API beta (`server-side-fallback-2026-07-01`) in which the API retries on Anthropic's recommended model or on a list set in the request. When the choice of model depends on your app's logic, the approach to follow is retrying the refused request on another model.

A second alternative, client-side fallback, serves different needs. Choose it when you want the SDK to perform the retry, or when server-side fallback doesn't support your model or platform. One request can't combine `fallbacks` with the client-side fallback middleware, so pick one of those two per request.